A bookkeeper who runs her own practice planned her social posts weeks ago, got busy, and approved the plan much later. When the posts are sent for scheduling, one comes back with an error and she cannot see why.

The gotchas file of the canva-creator skill, in Anthropic's Small Business plugin, describes this case. According to the file, HubSpot rejects social posts with a validation error when `scheduledAt`, the field that holds a post's scheduled time, is in the past. This can happen when a calendar was built on an earlier date and the owner is only now staging the posts, because some dates may have passed.

In the skill's example, the calendar is built on April 1st and approved on May 15th. Staging without a check makes the post for "April 30th 10:00 AM" return 400. The skill has Claude check the dates before staging.